A backend developer at a logistics firm has an agent defined on Amazon Bedrock and a sandbox ready for it. She wants her service to start a fresh working run of that agent for each shipment dispute. In Claude Managed Agents on Amazon Bedrock, that run is a session, and the beta Create Session endpoint makes one: `POST /anthropic/v1/sessions`.

Two body fields are required. `agent` identifies the agent, and `environment_id` is the ARN of the sandbox where the session's built-in tools run. She can also add `budget` (a spend ceiling), `execution_identity` (the IAM role the session runs as) and `initial_events` (opening user messages). The headers `anthropic-version` and `anthropic-beta` are both optional.

```
POST /anthropic/v1/sessions

{
  "agent": "<agent ID>",
  "environment_id": "<sandbox ARN>"
}
```